Priya looks after the Macs in an agency's communications office. A designer's Mac has two sets of pushed Claude Desktop settings, one applied to the designer's user account and one applied to the whole computer. The agency's connection address went into the first set, and the app offers nothing but the claude.ai sign-in.

On a Mac, Claude Desktop can show only the claude.ai screen, with no Claude for Government organization option, when `bootstrapUrl` is missing from the computer-level profile. That key tells the app where to reach Claude for Government.

Because this Mac has both a user-level and a computer-level profile, Priya copies all of her keys, `bootstrapUrl` included, into the computer-level one. The app reads managed configuration at launch, so the designer fully quits it, including from the menu bar, and reopens it. The screen should then offer **Sign in with your organization**.